"Turning conversation into knowledge: how Slack builds human-agent teams" is an Anthropic article built around a conversation with Jaime DeLanghe, Chief Product Officer at Slack. It is the second post in Anthropic's series on building human-agent teams. The first post in that series shared what Anthropic had learned building teams with multiplayer AI, and this one presents best practices from Slack.